**I see that `internalAccount` in TRES has a `positions` sub-field, so I figured that's where the validation skill reads current DeFi holdings. Am I off?**

You are. The `tres-asset-balance-validation` skill in the TRES Finance plugin for Claude Code tells Claude not to use the `positions` sub-field on the `internalAccount` query. That sub-field returns all historical snapshots, which can be 3000+ entries per wallet, and the skill warns that it will time out or exceed token limits. For DeFi positions, the skill uses a dedicated TRES GraphQL query, `getStatelessWalletsPositions`, which returns current positions only. The `internalAccount` query is still used, but just for wallets and balances.